**Unpublished Zoom apps and meetings in other accounts**

An app built on the Zoom Meeting SDK for Web that is absent from the Zoom Marketplace gets blocked when it reaches for a meeting belonging to another account. Any one of three changes is listed as a solution by the Zoom plugin in Anthropic's knowledge-work-plugins repository: Marketplace publication, staying with meetings inside your own account, or presenting an OBF token (App Privilege Token) as authorization. The block itself is reported as a cross-account join failure, and its error code is 4011.